`traces.endpoint_url` is a traces setting of a Claude API telemetry destination (an OpenTelemetry export target), and it constrains updates to the destination's base `endpoint_url`. When a destination has a `traces.endpoint_url`, an update that changes the hostname or port of `endpoint_url` must also set `traces.endpoint_url`, either to a URL with the new hostname and port or to `null`. Such a move also removes the registered headers. With an example host:

```json
{
  "endpoint_url": "https://otel-new.example.com",
  "traces": {"endpoint_url": null}
}
```